**Client side and server side in Canopy: a comparison**

Canopy, the project management app described in `prompts/canopy/BUILD_PLAN.md` of Anthropic's archived `riv2025-long-horizon-coding-agent-demo` repository, divides several jobs between a React frontend and a Lambda and DynamoDB backend. The table shows what the plan specifies on each side.

| Concern | Frontend | Backend or API |
|---|---|---|
| Search | MiniSearch for instant search | DynamoDB query with global secondary indexes (GSIs) for filtering |
| Requests | A fetch-based API client | Endpoints that all return JSON and use standard HTTP status codes for errors |
| Connection | Base URL from `VITE_API_URL` at build time | CORS allowing the CloudFront domain as origin |

A second division lies within the frontend. React Query manages server state and gives the API client caching and optimistic updates. Complex state is handled by React Context with `useReducer`.

The frontend foundation is React 18, built with Vite 6, styled with Tailwind CSS v4 using the `@tailwindcss/vite` plugin, and routed with React Router v7.

The plan's library list varies in how tightly it states versions. `@dnd-kit/core` is given as v6.3.1 and is paired with `@dnd-kit/sortable` for drag-and-drop Kanban boards. Recharts is given as v3.5 and draws the burndown, velocity and pie charts. Two libraries carry only a major version: date-fns v4 for date handling and formatting, and uuid v11 for unique identifiers. Lucide React, for icons, and React Markdown, for rich text descriptions, are listed with no version number.